If a Claude Managed Agents (beta) session is running in your workspace and you want to know who launched it, no code is needed. Go to `platform.claude.com/sessions` in the Claude Console, where all of the workspace's sessions are listed, and find the row for that session. The creator appears in the **Created by** column of this Sessions page.